**Q: In a big AI migration, who decides whether the ported code is right: reviewer agents or tooling?**

Both have a role, and Anthropic's July 2026 best practices for code migrations with Claude Code separate them: "Make review adversarial and verification mechanical." Adversarial review, where reviewer agents evaluate other agents' work, allows for longer-running tasks, and Anthropic says it is often worth the token consumption. The referee, though, should be a script, such as a compiler, a diff or a test suite. In the translation step, for instance, two adversarial reviewers work in separate contexts, and their disagreements go to a third agent.